For an astronomy club's observing-log summarizer, a Rust developer is hunting for a build option. She has gone through the feature table on the Anthropic Rust SDK's documentation page: `admin`, `schemars`, `bedrock`, `aws`, `vertex`, `google-cloud`, `foundry`, `opentelemetry-0_33`, `test-util` and `native-tls`. None matches, and she is about to conclude that the crate offers nothing more.

The table is partial. The SDK's reference lives on docs.rs at https://docs.rs/anthropic, and it lists the other Cargo features, the named switches that add optional parts of the crate. That is the place to check before giving up or writing a workaround.

If she finds what she wants there, she turns it on the usual way:

```bash
cargo add anthropic --features <feature>
```

The Rust SDK is in beta, so minor releases before version 1.0 can include breaking changes.